No Node.js, no npm and no local server: that is the setup burden, or lack of it, for managing Hostinger services from Claude Code. The reason is that Claude talks to Hostinger's remote MCP server rather than to a process on the user's computer. The plugin that makes this connection is the Hostinger Connector, listed in the Claude plugin marketplace.